**Q: My older Managed Agents webhook handler reads `data.id` for everything. What's the right way to route events and find the resource now?**

Switch on `event.data.type`, then read the ID field named for the resource, because `data.id` is deprecated. A `session.status_idled` event carries `data.session_id`, and a `vault_credential.refresh_failed` event carries `data.vault_credential_id`. In the Python SDK, with `event` returned by `client.beta.webhooks.unwrap()`:

```python
data = event.data
match data.type:
    case "session.status_idled":
        session = client.beta.sessions.retrieve(data.session_id)
        notify_user(session)
    case "vault_credential.refresh_failed":
        alert_oncall(data.vault_credential_id)
```

`notify_user` and `alert_oncall` stand for your own functions. The session branch calls `retrieve()` because webhook payloads hold only the event type and IDs. The credential branch passes the ID along so that on-call knows which credential failed to refresh.